**Q: What framework does Claude Academy's "AI capabilities and limitations" course use?**

The course is organized around four properties of generative AI:

- **Next Token Prediction:** where AI answers come from.
- **Knowledge:** what the model actually knows, and why it can be confidently wrong.
- **Working Memory:** what the model is paying attention to right now, and what falls off the edge.
- **Steerability:** how much control your instructions really give you.

None of the four is presented as purely a strength or purely a weakness. Each is treated as a spectrum running from capability to limitation, so the practical question for any task is where on that spectrum it lands.